Priya runs engineering at a logistics firm, and every month she pastes numbers from her developers into a spreadsheet to see how much they use Claude Code. Claude Code's analytics dashboard and analytics API give an organization that visibility, but access depends on how her team signs in.

With a Claude subscription, meaning a claude.ai sign-in, the dashboard comes with the Team and Enterprise plans, and the API is Enterprise only. With the Anthropic Console she gets the dashboard and the API and nothing more, because contribution metrics require a claude.ai Team or Enterprise organization. On Amazon Bedrock, Claude Platform on AWS, Google Cloud (Anthropic managed), Google Cloud (Google managed), or Microsoft Foundry, neither the dashboard nor the API is available.

Priya's team is on the Team plan, so she can use the dashboard and contribution metrics now. Pulling data through the API on a subscription would take Enterprise.